Overnight, a brewery's ordering agent drafts hop and malt purchases, and a small server gets a ping once the agent needs a human answer. The developer writing up the system notices that each ping holds only an event type and an ID. She wonders whether something so small is classified separately from the agent itself.

It isn't. Those pings are webhooks, the beta feature of Claude Managed Agents that reports major state changes without polling. Webhooks are a Managed Agents sub-feature, and the HIPAA status of Managed Agents, not eligible, applies to every sub-feature. A delivery returns the event `type` and `id` instead of the full object so that retries don't carry stale data and deliveries stay small. That design does not change the status. Her write-up should therefore record "not eligible for HIPAA" for the webhooks just as it does for the sessions they report on.